**Q: If I pick "Allow" when Claude Tag asks to use my personal connectors in a channel, it filters out anything sensitive, so I'm safe?**

Don't treat it as a guarantee. With Allow, Claude posts its responses directly to the channel. Before posting, it checks each response and holds any that look sensitive so that you can review them. The check can miss things, though, and whatever Claude posts is visible to everyone in the channel.

If you want to see everything first, choose Allow with review, where Claude shows you every response to approve before it posts. On the Enterprise plan, an Owner of your Claude organization can remove one of these two Allow choices, so you may see only one.